**Do all approved companies get the same EFS rights, whatever kind of Claude product they sell?**

No. A company can hold Anthropic's approval to offer Enterprise Frontier Safeguards (EFS) to its customers and still be unable to offer it for a promptable offering, which is one where end users send open-ended prompts and receive open-ended output.

If your product works that way and you can't say for certain that your company qualifies, raise it with Anthropic ahead of the one-time organization setup. The contact is your Anthropic account team, or the Anthropic sales team if you don't have an account team. Offering EFS to customers is a beta feature, available under your agreement with Anthropic.